A stationery retailer in Osaka has an agent write product listings, and its admin form for job limits has two dropdowns: one for currency, defaulting to yen, and one offering a "soft" or "strict" limit.

Neither dropdown has anything to select between in Claude Managed Agents. A session budget, the hard spend ceiling passed when a session is created, has a `type` that is always `"limit"`. Its `max_list_cost.currency` takes an uppercase ISO-4217 code, and `USD` is the only supported currency. Both values can be constants in the code, leaving the amount as the one real input:

```json
{"type": "limit", "max_list_cost": {"amount": "1800", "currency": "USD"}}
```

The amount is an integer string of cents, so this caps the session at $18.00. If staff think in yen, the retailer's own code converts their figure to US cents before the create call.